**I'm new to the theme-factory skill. With Arctic Frost, which colors go behind the content, and is one of them also meant for text?**

Two of the four Arctic Frost colors have a background role. Ice Blue, `#d4e4f7`, is for light backgrounds and highlights. Crisp White, `#fafafa`, is for clean backgrounds and text, so it is the color that doubles as a text color. Each has a second job that tells them apart: highlights belong to Ice Blue and text belongs to Crisp White. These roles are set in `skills/theme-factory/themes/arctic-frost.md` in Anthropic's anthropics/skills GitHub repository. The theme's remaining colors, Steel Blue (`#4a6fa5`) and Silver (`#c0c0c0`), are accents.